Section 6, titled Support and Warranties, of the Individual Contributor License Agreement v2.2 (the file CLA.md in the anthropics/terraform-provider-anthropic repository) addresses whether contributors must support their work. It states that contributors are not expected to provide support for their Contributions, meaning the original works they submit to Anthropic, PBC, except to the extent they want to. A contributor may offer that support for free, for a fee, or not at all.